A seasonal developer returns to a ski-rental company to resume work on its booking chatbot. She was removed from the company's Claude Platform organization in spring and re-invited in autumn, and the Claude API key saved on her laptop no longer works.

That key was a personal key, one belonging to her as a user. Claude Platform archives personal keys when their user is removed from the organization, and a new invitation does not restore archived keys. She needs to create new keys and replace the old value wherever she stored it, such as her `ANTHROPIC_API_KEY` environment variable.

For parts of the chatbot that run all year, a service account key avoids this seasonal break, because it keeps working even if the user who created it is removed. It does stop working in a workspace shortly after the service account itself is removed from that workspace.